A developer wants a plain-language account of the structured output his system returns, but he expects to spend an afternoon first explaining what every field means. Stairwell's team skipped that step when working with Claude. A schema is the description of how data is structured, and Ben Smith, VP of Engineering at the cybersecurity company Stairwell, said: "We didn't have to tell Claude the schema of our response." The team pasted in the results of the API call and asked, "Can you summarize this in English?" Smith's verdict, quoted in Anthropic's Stairwell case study, was that "it does a really good job." This is his account of Stairwell's own security data.